**My self-hosted Claude Code sessions die instantly with "child exited 126". What did my wrapper do wrong?**

If the log line ends in `Argument list too long`, look at how your wrapper script builds the system prompt. In Claude Code self-hosted environments (public beta on Team and Enterprise plans), the wrapper is the executable the runner starts in place of the Claude Code binary. On Linux, a wrapper that joins the prompt sent by Anthropic's control plane and its own text into one `--append-system-prompt` argument fails at session start once that argument reaches 128 KB. The runner logs a line like this:

```text
Session <id> finished: failed — reason: child exited 126: /opt/wrapper.sh: line 9: /usr/local/bin/claude: Argument list too long
```

On v2.1.283 or later, leave the prompt file flags in `"$@"` and pass only your own text.